**Anthropic signs its Inference hooks calls, so my starter server that always returns allow is already protected from unsigned requests, right?**

No. A signature only helps if your code checks it. With Inference hooks (available only to Claude Enterprise organizations), a minimal AI security server that reads the body and returns `{"action": "allow"}` never looks at the signature, so it accepts every request, including unsigned ones. That server is enough for a first verdict round trip. Add signature verification before you enforce. The signature arrives in the `webhook-*` headers, which Anthropic includes on requests once your organization has a signing secret.